Tool calls from a response that missed its schema are normally skipped by the beta Claude SDK tool runner, but TypeScript and PHP code can cause them to run. It happens when the failed turn, whose stop reason is `schema_enforcement_failed` on models later than Claude 5.5, ends up as the final entry in the runner's messages. Omit that turn from anything you pass to `pushMessages()` or `setMessagesParams()`.